The application-data directory of Claude Desktop on third-party (3P) is the folder on the device where the app stores conversation history, settings, and locally authored configuration. Its permissions keep out other standard OS accounts on the same machine, which can't read the files inside. Administrators are the exception and can read them. On macOS and Linux, the app creates the directory with owner-only permissions. On Windows, the directory takes the permissions of the user's profile.